`ANTHROPIC_ENVIRONMENT_KEY` is the wrong fix when a worker in a per-session Claude Managed Agents container, on a self-hosted environment, fails with an error asking for it. Supplying that key would open every session in the environment to the container. Check two things instead. First, confirm the version is at least `ant` CLI 1.32.0, Python SDK 1.5.0, TypeScript SDK 0.125.0 or Go SDK 1.72.0. Second, check the work secret, which should reach the container as `ANTHROPIC_WORK_SECRET`.